**`session.thread_status_running` and `session.thread_status_rescheduled`**

These two events describe threads in a Claude Managed Agents (beta) multiagent session, in which each agent runs in a context-isolated event stream called a thread. `session.thread_status_running` says that a thread started activity. `session.thread_status_rescheduled` says that a thread met a retryable error and is rescheduling. Both appear on the session stream, and both identify their subject through `session_thread_id` and `agent_name`.